When a reply in a hotel concierge app is slow, the on-call engineer pieces together timestamps from several log files. She would like each Claude call to show up in the monitoring dashboard beside the app's other traces. The app uses Claude Models on Google Cloud (Anthropic managed), the platform operated by Anthropic.

The matching feature is OpenTelemetry tracing of API spans (destinations). Whether she can use it here depends on one check: it is available only if Anthropic's API tracing documentation page names this platform.

The usual shortcut doesn't apply. Most features on this platform follow the first-party Claude API, but API span tracing is among the exceptions, and Google's Vertex AI is a separate platform whose support proves nothing here. If the page doesn't name the platform, she should not plan the dashboard around these spans.